**DeBank API errors in tres-asset-balance-validation**

The tres-asset-balance-validation skill, part of the TRES Finance plugin for Claude Code, uses a DeBank API key to check TRES Finance balances, and it prescribes a message for each of two DeBank errors. On a `401` error it tells Claude to display "Invalid API key" in the artifact. On a `429` error it tells Claude to display "Rate limited — reload in 60s".